Classifying failures per model comes before quoting any gap when a `/claude-api hillclimb` loop has compared models on an eval. The step looks for failure modes that only one model triggers, for example a tool-calling convention that the eval harness (the code running the cases) rejects from that model. A failure of that kind is a harness bug confounding the comparison, not a difference in capability. The report gives the gap twice: once with the affected attempts and once without them.